**What name pattern should I filter on in IAM to list the roles from our EFS storage setup, and how many should turn up?**

For a new Amazon S3 setup of Enterprise Frontier Safeguards (EFS, in beta) customer-owned storage, expect seven roles, named like this:

```
anthropic-efs-<RoleDigest>-<ending>
```

`RoleDigest` is a 20-character value specific to that one setup. The ending identifies the role's job, because each role allows one kind of work: `ingest`, `read`, `maintenance`, `media-erasure`, `verify`, `transcripts` and `review`.

An earlier setup may have fixed names instead, such as `anthropic-efs-ingest`. If such a setup passed **Test setup**, leave it alone. Applying a seven-role file in its Terraform folder deletes the fixed-name roles and cuts off Anthropic's access.